**Cleaning up after a museum leaves**

A museum stopped using an audio guide script generator, and the developer unlinked it. Two leftovers raise questions: the museum still appears on the Claude Console's User profiles page, and its OAuth tokens still sit in the app's secret store. The app bills customers with Linked billing, which belongs to Claude Platform OAuth, a beta service.

The listing is expected. A user profile is the record that the developer created in their own organization to link the customer, and unlinking doesn't delete it. The profile stays, with the status **Unlinked**, which only members with the Admin role can see.

The tokens can go. Once the connection is unlinked, its OAuth tokens stop working, so the developer can delete them from the secret store. If the museum comes back, it approves again with the same profile.